Kwame is wrapping up a contract and wants to disconnect Claude Code from the client's hosted project tracker, which he signed in to with OAuth. He also wants the access he granted to end on the tracker's side.

Removing the connection covers only part of that. When a remote MCP (Model Context Protocol) server is removed, Claude Code deletes the OAuth tokens and client registration it stored for that server. It doesn't revoke the tokens at the authorization server that issued them.

To revoke them, Kwame logs out first and removes second, running both commands in his shell:

```bash
claude mcp logout <name>
claude mcp remove <name>
```

`claude mcp logout <name>` has to come before `claude mcp remove <name>`, and it revokes the tokens only where the authorization server supports revocation.